Since the greenhouse irrigation agent already remembers watering schedules between runs, its developer considers saving the weather service's API key in the same notes so that it never has to be supplied again.

That is unsafe. Those notes are a Claude Managed Agents memory store (public beta), a collection of small text documents that persists across sessions, and credentials, API keys and tokens must never be kept in one. Memories come back verbatim into future contexts. A key written a single time is therefore replayed into every later session that mounts the store, including sessions that have nothing to do with weather.

The weather key belongs in a vault, as an `environment_variable` credential. The watering schedules can stay in the store. If a secret has already been written to a memory, the developer should delete that memory and redact the affected memory versions, which are the immutable snapshots created by each change.